**Q: I'm new at a private equity firm, and I've been handed a pile of diligence notes, financial analysis and deal terms to turn into something for the committee that approves deals. Can anything in the Valuation Reviewer plugin help with that?**

The `ic-memo` skill is the part to look at. It is one of four skills in Valuation Reviewer, a plugin in the Claude marketplace on claude.com. IC is short for investment committee, and the skill drafts a structured investment committee memo for private equity (PE) deal approval. According to the plugin's listing, `ic-memo` synthesizes three kinds of material, which match what you were given: due diligence findings, financial analysis, and deal terms. It combines them into what the listing calls "a professional IC-ready document."